`CLAUDE_CODE_CERT_STORE` can narrow Claude Code's certificate trust to a single source. With the value `bundled`, Claude Code trusts only the Mozilla CA (Certificate Authority) set that ships with it:

```bash
export CLAUDE_CODE_CERT_STORE=bundled
```

With the value `system`, it trusts the operating system's certificate store instead of the bundled set:

```bash
export CLAUDE_CODE_CERT_STORE=system
```

One fallback applies: when the OS store contains no usable certificates at all, Claude Code uses the bundled set.